Over a year, a documentation lead has changed the name of the same Claude Code plugin twice, from `doc-lint` to `docs-check` and then to `docs-review`. She records the old names in her catalog, and the check says that a chain does not resolve.

The `renames` map in `marketplace.json` is keyed by old name. Each target must be a name in `plugins[]`, another key in `renames`, or `null`.

```json
"renames": {
  "doc-lint": "docs-check",
  "docs-check": "docs-review"
}
```

This resolves when `docs-review` is an entry in `plugins[]`. She had left out the second line, so `docs-check` was neither a plugin nor a key. `claude plugin validate` reported the Error `chain does not resolve (<reason>) — target must be a name in plugins[], a key in renames, or null`. A malformed target gives a separate Error on `renames.<old>`: `target "x" is not a valid plugin name (PluginIdSchema)`.